An endpoint URL stays under Anthropic's key while the same endpoint's signing secret can sit under the customer's key: that split describes organization webhooks (beta) on Claude Platform with CMEK, or customer-managed encryption keys. The customer-key side holds names, descriptions, and signing secrets, and it applies only if the Default Workspace has a key. Event types, URLs, and any other field fall on Anthropic's side.